**What the retriever calls after hybrid search**

Once the initial hybrid search (vector plus BM25) has finished, the retriever automatically hands the results to a function that asks Claude to reorder them by relevance. In Claude Academy's "Claude with Amazon Bedrock" course, that function is written in Python, accepts the arguments `docs`, `query_text` and `k`, and is named `reranker_fn`:

```python
def reranker_fn(docs, query_text, k):
```